Kwame, a data analyst at a city transit office, has two things he wants his coding assistant to keep for good: a personal preference about how he likes charts labelled, and a naming convention that belongs to one project. He also wants to look them up separately later.

In the Cognee Memory plugin for Claude Code, the component for this is `cognee-remember`. It stores data permanently in the Cognee knowledge graph, and it accepts a data category, which is one of `user`, `project` or `agent`. The category tags the data with the correct `node_set`, and that tag is what allows filtered retrieval afterwards.

Kwame would store his chart preference under the `user` category and the naming convention under `project`. A later search filtered by category can then target one kind of data.